`session_history` is a list in `study-plan.yaml`, the plan file kept by the study-plan skill of the law-student plugin in Anthropic's claude-for-legal GitHub repository. A new plan starts it empty, and it grows after each study session, when the skill that ran the session (bar-prep-questions, flashcards, drill or irac) appends an entry. The study-plan skill uses this record as the basis for adapting the plan.

```yaml
session_history: []  # appended by bar-prep, flashcards, drill, irac as sessions complete
```